Devon has pasted nearly the same fetch-and-parse code three times in his Go weather program, once for locations, once for forecasts and once for alerts. Only the result type differs, and he is tired of fixing bugs in triplicate.

The Model Context Protocol (MCP) weather server in Go solves this with one generic helper for the National Weather Service API:

```go
func makeNWSRequest[T any](ctx context.Context, url string) (*T, error)
```

It builds a GET request with `http.NewRequestWithContext(ctx, http.MethodGet, url, nil)` and then sets two headers, using the constant `UserAgent = "weather-app/1.0"`:

```go
req.Header.Set("User-Agent", UserAgent)
req.Header.Set("Accept", "application/geo+json")
```

The request is sent with `http.DefaultClient`, and the JSON body is decoded into the type `T`. Callers choose the type, as in `makeNWSRequest[PointsResponse](ctx, pointsURL)`, where `PointsResponse` is the struct holding the forecast URL and `pointsURL` is the address to fetch.